A secondary school teacher has outlined next term's biology unit with Claude in Markdown, the plain-text format that marks headings and lists with simple symbols. She uses xTiles and wants the outline to become content there without rebuilding it by hand.

The xTiles plugin for Claude has six tools that create content from Markdown, and their names show what is created or where it goes. For a whole project there is `xtiles_create_project_from_markdown`, and for a view there is `xtiles_create_view_from_markdown`.

The other four create tiles:

- `xtiles_create_tiles_from_markdown_by_view`
- `xtiles_create_tiles_from_markdown_in_view`
- `xtiles_create_tiles_from_markdown_in_my_planner`
- `xtiles_create_tiles_from_markdown_in_project_planner`

Two of these names refer to a view, one to "my planner" and one to a project planner. The plugin is installed with the "Add to Claude" link on its Claude marketplace page, claude.com/marketplace/plugins/xtiles.